# Self-test: filling in a Claude Platform user profile

These questions cover the body of `POST /v1/user_profiles`, the Claude API call that creates a user profile, the record for one end customer.

**1. Which fields are mandatory?**
None in general. The single exception is an end customer who buys API access from you, whose profile needs `access_type` set to `passthrough`.

**2. Which fields sit inside `external_user_details`?**
There are seven: `entity_type`, `country`, `reference_id`, `onboarded_at`, `account_status`, `name_hash`, and `email_hash`. The fields `access_type`, `name`, and `metadata` are sent outside it.

**3. A company is known internally by a nickname, and you have its legal name. What goes in `name`?**
The legal name. If `name` is sent, it should be the customer's real-world name, which for a company means the legal name when you know it. When a name can't be shared, omit `name` and send `external_user_details.name_hash`.

**4. Where does the email address go?**
Nowhere, since the profile has no field for it. Send `external_user_details.email_hash` in its place.

**5. Your business and the customer are in different countries. Which one is `country`?**
The end customer's.

**6. Two profiles share a `reference_id`. Is that an error?**
No. The field takes your own stable ID for the customer, and uniqueness isn't required.

**7. You don't know when a customer was onboarded. Should you send a dummy `onboarded_at`?**
No, leave the field out. A value in `external_user_details` can be replaced later, but it can never be cleared.

**8. May a profile contain protected health information (PHI)?**
It may not, because the user profiles API isn't a HIPAA-eligible service.